**VS Code's telemetry setting and Claude Code sessions**

Switching off VS Code's own telemetry setting gained an effect on Claude Code on October 26, 2026. With version 2.1.311, sessions that the VS Code extension started while that setting was off stopped sending usage metrics and error reports, and they also stopped fetching feature flags. The extension produced this result by launching those sessions with `DISABLE_TELEMETRY` set.